**Keep-tail and background compaction: four options without the beta**

Keep-tail compaction (summarize older turns, keep the newest verbatim) and background compaction (swap a summary in later) both fail the Claude API's preserved-thinking check on models such as Claude Fable 5.1. That check binds each thinking block to the history before it. Without the `compact-2026-09-04` beta, an app has four choices:

1. Use server-side compaction or context editing where the product can.
2. Use simple compaction, which sends the summary plus the new turn and replays nothing older.
3. Keep the scheme and strip thinking from retained turns in a deterministic, recorded way.
4. Keep the scheme and send `drop_block`.